Five to ten discussions is the cap on what Claude reports from a topic search across Slack channels: "Limit output to the top 5-10 most relevant discussions to keep results manageable." An empty search has its own handling, in which Claude offers the user broader queries or different search terms to try. Steps 5 and 6 of the `find-discussions` command, in the Slack plugin within Anthropic's knowledge-work-plugins GitHub repository, set both behaviors.